`validate` is one of two methods on `client.beta.organization.external_keys`, the Python SDK accessor for customer-managed encryption key (CMEK) external keys in the Claude Admin API. The other method is `create`. Both belong to the resource at `/v1/organizations/external_keys`. Unlike members, workspaces or API keys, external keys have no `ant` CLI command listed among the Admin API's covered endpoints.